US Data Zone Standard is a deployment type available to Claude in Microsoft Foundry deployments hosted on Azure. Choosing it keeps inference within the United States. It is the Foundry equivalent of setting `inference_geo: "us"`, the US-only inference option on the Claude API, and it applies the same 1.1x pricing multiplier. In Foundry, the data residency multiplier is tied to deployments that use this type.